Prompt alerts and late-arriving activities call for different look-back windows when you copy Security posture activities from the Compliance API Activity Feed into a SIEM (security information and event management system). Alerting is served by reading the previous 4 hours at whatever interval your alerts require, with 5 minutes as an example. Activities that show up much later are caught by reading the previous 15 days once a day. You write the loop only once and schedule it both ways: as the 4-hour frequent run and as the 15-day daily re-read.